**What changes the moment I lift the spending cap on a Managed Agents session that stopped at `budget_reached`?**

Two things change when you raise or remove the budget on a Claude Managed Agents (beta) session that is `idle` with `budget_reached`. The session accepts a `user.message` again, where it returned 400 before. The workflow runs that the budget paused also resume. Those runs are background executions of programs that the agent wrote to run many agents.

Runs that a `user.interrupt` also paused are the exception: the budget change doesn't resume them. For those, follow up with a `user.message` asking the agent to continue its runs. One more condition applies: if the session's usage includes a model with no list price, only removing the budget resumes the runs.